`server` is the subject that identifies scheduled deployments (agents run at set times) created with the server API key on a self-hosted Claude Managed Agents server. Pass it in the creator filter:

```
created_by_ids[]=server
```

Send the betas `managed-agents-2026-04-01` and `self-hosted-2026-12-01` with the request, or everyone's deployments are listed. Review the results when someone who held the key leaves, because these deployments keep running after the key is replaced.